Cognitive challenges affect many people in the epilepsy community, and they can make a conversation from a few days earlier difficult to recall. David-Alexandre Jost of the Epilepsy Foundation gave this as the reason behind a finding from the Foundation's weekly analysis: many power users were using its AI assistant like a diary and wanted it to hold onto what they said. When Jost spoke with Anthropic, that wish could not be met, because each session began from scratch in Sage, the Foundation's Claude-powered assistant.